Several Claude for Legal plugins extend their reach through connectors that need the customer's own subscription. In `legal-builder-hub`, clause libraries and contract review assist come from Lawve AI. The self-represented litigant workflow in `legal-clinic` runs through Courtroom5. Outside counsel panel and matter routing for `litigation-legal`, `corporate-legal` and `commercial-legal` use TopCounsel. Within `litigation-legal`, calendaring and clinic-style matter management are supplied by Aurora, and chronologies, tagged sets and e-discovery productions by Everlaw.